Attributing Claude Managed Agents (beta) usage to an individual member is possible in the usage report of the legacy Usage and Cost API, provided the session began in the Claude Console or through a personal key scoped to a single workspace. In those cases the report records the ID of the member who started it. To see usage broken out that way, group the report by `account_id`.